A tourist keeps running into menus and station signs he cannot read. Each time, he unlocks his iPhone, finds the Claude app and only then gets a picture to Claude, which feels slow with a queue behind him.

Claude for iOS has a control for this, called "Analyze Photo with Claude". It quickly sends images to Claude for analysis directly from Control Center or the Lock Screen. Once it is added to the Lock Screen, he can access the control without needing to unlock the device or open the Claude app first.

He has to add it before using it. For the Lock Screen, he picks it from the controls gallery after touching and holding the Lock Screen and tapping "Customize". For Control Center, he picks it after tapping "Add a Control". The control is available on iOS 18 and above.